**What happens when an image block says nothing about size?**

An ordinary image block in a Claude Messages request, one with only `type` and `source`, gets automatic resizing: when the picture exceeds the model's edge or visual token limit, Claude scales it down. Rejection in place of resizing is something each block has to opt into. The switch is the `oversized_image` key of the optional `transformations` object. Its value `"downsize"` matches the behavior of a block without the field, and its other value, `"error"`, refuses the request.

```json
"transformations": { "oversized_image": "error" }
```